# Worked example: letting the API's default effort apply in Claude Code

Priya wants a supported model to run at the API's default effort instead of Claude Code's default. That happens only when Claude Code sends no effort level with its requests.

**Step 1: export the variable.** She starts `claude` from a shell where `CLAUDE_CODE_EFFORT_LEVEL` is `auto`. The value `unset` would do exactly the same thing.

```bash
export CLAUDE_CODE_EFFORT_LEVEL=auto
claude
```

**Step 2: look at the header.** A header level such as "with low effort" reflects the user's effort setting or the model's default, and the footer briefly shows a level after a change, even while Claude might be working at the old one. When no level is sent, neither place shows one.

**Step 3: confirm it.** At the Claude Code prompt she runs `/effort status`. Two outputs are possible:

* `Effort level: auto` means no level is sent.
* `Effort level: auto (currently <level>)` means a level is still sent.

Priya gets the second form. She first rules out an old build, because before v2.1.304 the command printed `Effort level: auto (currently high)` even while nothing was sent. Her version is newer, so the output is accurate.

**Step 4: lift the cap.** To send no level, she has to lift any cap on her effort level. She finds `maxEffortLevel` in her settings, and she can either delete it or set it to `max`. Had the cap been a per-role limit from her organization, she would have asked an organization admin to raise it to `high` or above and then restarted Claude Code.

With the cap gone, she runs `/effort status` again and looks for the bare `Effort level: auto`.